**Q: Our services are spread over a few platforms, including Kong and AWS Bedrock. I assume that with the MuleSoft plugin for Claude we'd have to build the catalog of them by hand first?**

According to MuleSoft's listing in the Claude marketplace, you would not. The Scan feature of the MuleSoft MCP (Model Context Protocol) server is described as surfacing services automatically, "without manual cataloging." Both of your platforms are named: the listing says Scan works across AWS Bedrock, Kong, Apigee, Google Vertex "and more," so those four are not presented as the full set. Scan is one of the server's four key features, alongside Discover, Govern and Monitor.